`deploy-preview.yml` and `deploy-infrastructure.yml` are the two GitHub Actions workflows in the archived riv2025-long-horizon-coding-agent-demo repository that run on a push to `agent-runtime`, the output branch for the current build. `deploy-preview.yml` builds the generated app, deploys it to S3/CloudFront and posts the URL to the GitHub issue. `deploy-infrastructure.yml` runs CDK synth/test/deploy, writes `deploy-state` to SSM Parameter Store and triggers the frontend build.